**What the owner can still change after staging**

Staged social posts publish automatically at their scheduled times, but a business owner can still cancel or edit any of them in HubSpot until they go out. Claude states both points when it wraps up the sample boutique campaign in Anthropic's small-business plugin, alongside a link to the HubSpot campaign and a question about whether anything should change. That wrap-up is the final message to the owner in Stage 4 of the canva-creator skill's worked example.